**Scan override events: what identifies the plugin, version and scan? And why are there two version fields?**

The `claude_plugin_security_scan_override_updated` activity in the Claude Compliance API (`GET /v1/compliance/activities`) records an administrator allowing a plugin version despite its security scan's verdict, or that allowance being revoked. Five string fields identify the target:

- `marketplace_id`
- `plugin_id`: the identifier of the plugin.
- `plugin_version`: the version the decision applies to, as the security scan reported it.
- `plugin_version_id`: the identifier of the plugin version the decision applies to.
- `scan_id`: the security scan whose verdict the decision applies to.

The two version fields refer to the same decision in different forms. `plugin_version` is the scan's reported version, while `plugin_version_id` is the version's identifier.